A ski resort's operations assistant, running on `claude-opus-5-6` through the Claude API, has hundreds of tools for lifts, grooming and rentals. When Claude began looking up which tools it had, the developer assumed she needed to write the lookup herself and started a function to answer those calls.

No such function is needed with the built-in tool search tool, because the search executes on Anthropic's servers. Claude's call shows up as a `server_tool_use` block, a record of work the server has handled:

```json
{
  "type": "server_tool_use",
  "id": "srvtoolu_01ABC123",
  "name": "tool_search_tool_regex",
  "input": { "pattern": "weather", "limit": 10 }
}
```

She must never return a `tool_result` for an ID beginning with `srvtoolu_`; the API rejects a request that does. Her code answers only `tool_use` blocks, which are Claude's calls to the tools it discovered. Tool search is available on Claude 4.5 and later models.